**Q: We're a company with three Claude-based offerings. Do we get classified once as promptable or non-promptable for EFS, and why should I care which?**

The classification belongs to each offering, so your three can differ. When you provide Enterprise Frontier Safeguards (EFS) to end customers (your own customers), it settles two things for each offering:

- **Who can receive EFS.** Promptable: only eligible end customers. Non-promptable on Claude Platform: all of them, though those who store their own safety data and review their own Safety Cases must be eligible.
- **How many user profiles you need.** Promptable: one per end customer, or two if they serve Claude to their own customers. Non-promptable on Claude Platform: one shared profile, plus a separate one for each end customer that must be eligible.

For a non-promptable offering on a cloud platform, ask your account team which requirements apply.